Sharing a mod built in Claude Code means someone else has to install it. From version 2.1.290, Claude supplies the single command that other person needs to run, and it puts the same command into a README's install section. This behavior came from an improvement to one of Claude Code's built-in skills, the one named `plugin-authoring`.